# Troubleshooting: Claude Desktop on 3P and a gateway that requires mTLS

This entry applies when Claude Desktop on third-party (3P) uses a self-hosted LLM gateway that demands a TLS client certificate, known as mutual TLS or mTLS. A device holds that certificate in two places, and each place has its own check.

**Test connection passes, but Claude doesn't reply in the Claude or Code tab.** **Test connection** is one of the app's own requests, so it exercises the certificate in the operating system's store. Sessions run on Claude Code, which reads the certificate and its private key from PEM files. Confirm that the files exist and that Claude Code managed settings give their paths. A reply in each tab is the check for the files.

**Test connection fails.** Verify that the certificate and its private key are installed in the OS store, such as the keychain on macOS. Next, consider timing: the app presents the certificate only after the gateway's address is applied with **Apply Changes** and **Save & Restart**. An app that was already configured has to be quit and reopened.

**The address may be wrong.** **Gateway base URL** should look like `https://llm-gateway.example.corp`. Remove a trailing `/v1`, because the app adds `/v1/messages`.

**Local sessions work, but Code sessions over SSH or in WSL don't.** Claude Code needs a certificate on the SSH host, or inside the Windows Subsystem for Linux distribution, in addition to the one on the device. If you supply it through managed settings, follow the procedure for adding a key to Claude Code managed settings, since new ones can replace Claude Desktop's policy, including the sandbox.